**Can I pass local-time dates for last week when profiling tokens through Claude's usage endpoint?**

Convert them first. For a token profile from `GET /v1/organizations/analytics/usage`, put both ends of the range, `starting_at` and `ending_at`, on UTC midnights, and set `limit=1000`:

```
GET /v1/organizations/analytics/usage
    ?group_by[]=model
    &time_bucket_width=1d
    &starting_at=<UTC midnight>
    &ending_at=<UTC midnight>
    &limit=1000
```

Before the first query, read up on three behaviors of the Usage and Cost Analytics API: its date limits, how rows are paged, and its rules for empty results. These shape every read you make, on the cost endpoint as well as this one. Reuse the same range when you request the matching cost report.